Rosa maintains the website for a small bakery chain. The site's code sits in a folder on her laptop, and she has heard that Claude Code can edit code, but she avoids the command line and wants to see every edit with her own eyes before trusting it.

The Claude desktop app suits her. It offers Claude Code through a graphical interface, found in the **Code** tab at the top of the app's sidebar. Rosa points the Code tab at her website folder, describes the work she wants, and then looks over the resulting changes herself. No terminal is involved at any step. Following this setup requires a Pro, Max, Ultra, Team, or Enterprise subscription.